**Can I type Slack-style emoji codes in the Claude Code prompt? I'm new to it and keep reaching for `:heart:` out of habit.**

Yes, the Claude Code prompt input understands emoji shortcodes, and there are two ways to use them. Type a complete one such as `:heart:`, and Claude Code swaps it for ❤️ the moment you enter the closing `:`. If you only remember how the name begins, type `:` and at least two characters, such as `:hea`. A suggestion popup opens, and `Tab` or `Enter` inserts whichever emoji is highlighted.

Position matters: the shortcode has to be at the very start of the input or come after a space. A `:` inside a word or a URL therefore doesn't open suggestions.